**The `source="anthropic"` argument when listing Skills in Python**

`source="anthropic"`, passed to `client.skills.list` in the Claude Python SDK, asks the Skills API for all Anthropic-managed Agent Skills. The Skills arrive in the result's `data` attribute, and each one exposes an `id` and a `display_name`. In this excerpt, `client` is an SDK client that was set up earlier in the script:

```python
skills = client.skills.list(source="anthropic")

for skill in skills.data:
    print(f"{skill.id}: {skill.display_name}")
```

The loop prints four Skills: `pptx`, `xlsx`, `docx` and `pdf`.